**The post-migration effort sweep**

A post-migration effort sweep is a fresh comparison of `output_config.effort` levels, run after an application moves to a different Claude model. Its starting point is the new model's own default level. Two things rule out reusing the earlier choice: defaults are not the same across Claude models, and the token allocation behind a given level can change from one model to another.